Two teams at a mapping company believe they have separate capacity: one labels street photos' captions with Claude Opus 4.8, the other writes place descriptions with Claude Opus 4.6. Yet one team's bulk run throttles the other.

Claude API rate limits are set per model group. Models in a group share requests, input tokens and output tokens per minute (RPM, ITPM, OTPM), including any limit increase or workspace rate limit. The shared groups are:

- Claude Opus 4.x: Opus 4.8, 4.7, 4.6, and 4.5 (deprecated on the Claude API)
- Claude Opus 5.6 with Opus 5.5
- Claude Sonnet 5.6 with Sonnet 5.5
- Claude Fable 5.1 with Fable 5

Claude Fable 5.2, Opus 5, Sonnet 5, Sonnet 4.6, Haiku 5.5, and Haiku 4.5 each have limits of their own. Moving one team gradually to Claude Opus 5 would separate the two workloads.